An alert-tuning assistant at a verified security firm has a helper function that rebuilds the `messages` array on every request, trimming old log excerpts along the way. The team is about to move it from Claude Mythos 5 to Claude Mythos 5.2 and wants proof that the helper is safe.

On Claude Mythos 5.2, changing earlier turns invalidates the `thinking` blocks that follow, so code that builds its own array should run the edited-turns test:

1. Run a session against `claude-mythos-5-2` with the `thinking-binding-controls-2026-08-01` beta header and `prefix_mismatch_behavior: "drop_block"`.
2. Log `input_transformations`.
3. Fix every `prefix_binding_mismatch` entry.

From then on the history stays append-only: new turns are added at the end, and what was already sent is left alone. This brings a second benefit, because an append-only conversation history also keeps the prompt cache warm.